The company card that pays for a design studio's Claude Team plan expires at the end of the month, and the replacement has just arrived. The studio is also moving offices, so the founder wonders whether the address on the account matters.

For the card, an organization Owner goes to Organization settings > Billing and updates the Team plan's payment method there. The founder holds the Owner role, so she can make the change herself. The new payment method has to be a credit, debit, or prepaid card.

The address does matter. On a Claude Team plan, the billing address determines the organization's tax jurisdiction. With a move coming, she should check that the billing address reflects where the studio is billed. The Help Center article "Understanding your billing address and tax calculation" explains how to view or update it.